Deepcalc is a plugin listed in the Claude marketplace, where it carries the "Anthropic verified" label. Its maker is given as system operator. The plugin is for working with spreadsheets in Deepcalc, and its listing names three actions: reading them, checking them and changing them. Edits come with a condition, which the listing states as "every change waits on a branch for the person."